**Email rows in the canva-creator skill**

The canva-creator skill in Anthropic's small-business plugin treats email rows in the posting calendar differently from social posts: they skip Canva entirely. Such a row has its asset type marked "Email (text)". Claude writes the email's subject, preheader and body as plain prose in Stage 3, the caption drafting stage. In the skill's boutique example, a Jun 5 email receives the subject "Linen that actually breathes" and the preheader "New summer styles in — plus a small gift if you grab two."